To show Claude what another app's window looks like, click "+" in Claude Duet for Mac and choose "Take Window Screenshot." Picking the window already uploads the image, before anything is sent, though Claude only sees it once it is sent. For an ordinary file there are other routes: drop it into the app, attach it, or open it with Claude Duet.